After lunch, a freelance developer reopens her laptop to keep testing a meeting tool, and the events that arrived all morning have stopped coming. Her app still starts cleanly, and she has already confirmed that the address registered with Zoom looks right.

For a Zoom Rivet app, this is the "Webhooks never reach handlers" case in "Rivet Common Issues", the troubleshooting guide of the partner-built Zoom plugin in Anthropic's knowledge-work-plugins repository. Its symptom is that `client.start()` succeeds but no event callbacks fire. Besides checking the Marketplace endpoint URL's module port and its `/zoom/events` suffix, the guide lists two more checks. The `webhooksSecretToken` value must match the app configuration. The ngrok forward, which passes traffic on to her receiver, must be active and mapped to the receiver port. She should compare the token with the app configuration, then confirm the forward is running and aimed at that port.